`anthropic-ai/sdk` 1.0.0, like every later release of the Anthropic PHP SDK, sends API version `2026-10-21`. On Amazon Bedrock that version is accepted only for Claude 4.7 and later models. An application that calls a model older than Claude 4.7 on Bedrock therefore cannot use these releases and has to remain on 0.x, which this Composer command enforces:

```bash
composer require "anthropic-ai/sdk:^0.61"
```